A grant-writing platform uses an agent to comb through many funding sources in staged background jobs. The last job took longer and cost more than the developer hoped, and the summaries were thin. His instinct is to rewrite the system prompt and swap settings until something improves.

That job is a workflow run from dynamic workflows in Claude Managed Agents, the feature enabled by `workflows: {type: "enabled"}` in the `multiagent` configuration, where an agent runs many agents in phases. The agent writes the workflow itself, so the developer did not author the plan that produced the slow, costly run.

The first step toward a cheaper, faster or better run is to read the workflow the agent wrote, before changing anything. After reading it, he can base his edits on what the agent actually set up for the funding search.